A developer who wants to start a session in Claude Managed Agents needs an agent ID in hand before making the request. Sessions, the stateful interactions that produce an event stream, cannot exist alone; each one refers to an agent that was created earlier. Because the agent is reusable and versioned, the same ID can serve later sessions too. In the TypeScript SDK, the ID comes from `client.beta.agents.create()`, and it is then passed to `client.beta.sessions.create()` in the `agent` field.